**Q: Detective here. How do I ask Anthropic for account records for a case?**

Send the request by email. Anthropic accepts records requests this way from law enforcement agents, on the condition that the agent is authorized to gather evidence in connection with an official investigation. The address to write to is published in the Claude Help Center under "Law Enforcement Requests."

In the message, give your agency's name and location, the contact person's name and phone number, and the agency's official request email address. Describe the legal inquiry, state its matter type, attach relevant documentation such as a subpoena or warrant, and add the NCMEC report identifier if one applies. Keep in mind that Anthropic PBC discloses account records solely in accordance with its Terms of Service and applicable law.